**Private data access without running your own worker**

An internal API lives behind your firewall, an MCP server exposes it, and you would rather not operate an environment worker, the process that serves a self-hosted sandbox. Claude Managed Agents (beta) supports that arrangement. Leave the session in Anthropic's cloud sandboxes and let it reach the private server through an MCP tunnel. The same holds when the MCP server fronts a database. A self-hosted sandbox changes where the agent's code runs, and it is not a prerequisite for this connection.